**Looking things up in monday.com from Claude**

To read board items, an agent has `get_board_items`, and for board and project status insights it has `get_board_and_project_status_insights`. Updates come from `get_updates`, users and teams from `list_users_and_teams`, and automations from `list_automations`. Three further lookup tools are `get_user_context`, `search` and `get_monday_knowledge`. These eight tools for reading and finding information belong to the monday.com connector listed in the Claude marketplace.